**`destination_id` in List Telemetry Destination Workspaces**

`destination_id` is the string path parameter of the Claude API's beta List Telemetry Destination Workspaces endpoint. It holds the ID of the telemetry destination whose workspace list is being read, and that ID has the form `tdst_...`. Because it is a path parameter, the value goes into the URL itself, between `telemetry_destinations` and `workspaces`:

```
GET /v1/organizations/telemetry_destinations/{destination_id}/workspaces
```